Developers who want to try their own "Link your Claude organization" button need two Claude Console organizations: the one that owns the OAuth app and a separate one that plays the customer. The owning organization can't be the target of a link to its own app, and the stand-in must itself be eligible to link. This restriction applies to every app that uses linked billing, which Anthropic offers in beta.